**Q: I came across something called TestChimp MCP in the Claude marketplace. What is it, in a nutshell?**

TestChimp MCP is a Claude marketplace listing, found at claude.com/marketplace/plugins/testchimp-mcp. Its tagline describes TestChimp as a "QA platform for coding agents: plan, write, run and maintain tests from Claude." QA stands for quality assurance, the work of testing software. The tagline names four stages of that work: planning tests, writing them, running them and maintaining them over time. According to the listing, all four are done from Claude, which connects to your TestChimp project. The page has an "Add to Claude" button for adding it.